Luis collects his team's Claude Code plugins into a marketplace, a catalog that plugins are installed from. He wants a descriptive name and picks `claude.code.plugins`, figuring the dots make it his own. Adding it fails:

```text
Failed to add marketplace: "claude.code.plugins" is another spelling of "claude-code-plugins", a reserved marketplace name.
```

His name isn't itself on the reserved list, but Claude Code treats it as another spelling of the reserved name `claude-code-plugins` and refuses such a name at the moment a marketplace is added. Swapping the hyphens for dots did not make it distinct.

The fix is to rename the marketplace to something that doesn't spell a reserved name, such as `acme-tools`, and then add it again.